**Any code bundled with analyzing-financial-statements, or is it only instructions?**

It comes with code. The SKILL.md of the analyzing-financial-statements skill in Anthropic's claude-cookbooks repository names two Python scripts and divides the work between them:

- `calculate_ratios.py` is the main calculation engine for all financial ratios.
- `interpret_ratios.py` provides interpretation and benchmarking.

The first script produces the numbers, and the second deals with what they mean and how they compare with benchmarks. This fits the cookbook's description of Skills as packages of instructions, executable code and resources.